**Our company isn't on Claude Enterprise, but I spotted `claude_tag` under `client.beta.organization` in the Python SDK. Does that mean it's open to us?**

It doesn't. That namespace belongs to the Claude Tag API, a beta API that configures and audits Claude in Slack, and only Claude Enterprise organizations can use it. A call such as this one needs an Enterprise Admin API key with the `read:claude_tag` scope:

```python
client = anthropic.Anthropic()

workspaces = client.beta.organization.claude_tag.slack_workspaces.list()
```

Moving to Claude Enterprise would meet the first condition, and there is a second one to check. An Enterprise organization that has a restricted compliance configuration, such as zero data retention, gets a narrower API: `GET` and `DELETE` are the only requests it can send.